**Earlier thinking blocks: retention differs by Claude model**

Thinking blocks, the response blocks tied to Claude's reasoning in the Claude API, are not kept in the context by one rule for all models. The model in use determines which blocks from earlier turns stay. The outcome affects cost. A block that remains counts as input tokens at the length of the full thinking rather than of its summary, and a block that the API strips or drops is not billed.